**`"type": "http"` suggestion in MCP config errors**

`"type": "http"` is the fix that Claude Code began suggesting in version 2.1.202 (July 6, 2026) when an MCP (Model Context Protocol) server config contains `url` but has no `type`. Before that improvement, the same mistake produced the message "command: expected string", which was misleading. The suggested line is:

```
"type": "http"
```